An organization that connects the Claude add-ins for Microsoft 365 through an LLM gateway, Microsoft Foundry, Google Cloud Vertex AI, or Amazon Bedrock cannot have Claude carry a task from one Office app into another, because none of those four connection routes is supported for that purpose. The sign-in method that works is a direct login with a Claude account, which is the condition for using cross-app mode between Excel, PowerPoint, Word, and Outlook.